# How to run the "Tool or teammate?" exercise

"Tool or teammate?" is an exercise in the Claude Academy course *Building Effective Human-Agent Teams*. It checks an AI tool against the three key capabilities of a multiplayer agent, meaning an agent that works with a team rather than as one person's extension: its own identity and credentials, shared memory, and shared context. These parts are easy to overlook in a tool you already use.

**Step 1.** Choose one AI tool your team depends on. A chat assistant qualifies, and so does a meeting notetaker or the AI built into your documents.

**Step 2.** Fill in the bracket in this prompt and answer the three questions it produces:

```text
My team relies on an AI tool: [name it and say what we use it for]. I want to figure out whether it is a personal tool or closer to a teammate. Ask me three questions, one at a time, and wait for each answer. 1) Does it act under its own name and sign-in, or under mine? 2) Does it remember our goals between conversations, or start fresh each time? 3) Can it read what my team writes in our shared spaces, or only what I paste in?

Then tell me which it is today, what my team is probably re-explaining or losing because of that, and the smallest change that would move it one step toward teammate.
```

**Step 3.** Read the result, which covers the tool's current status, the likely cost to your team, and a suggested change. Write down that smallest change.